For the second day running, Mei typed the same correction into chat: her team's date handling goes through a shared helper, not ad hoc parsing. She wondered whether something this small deserved to be recorded.

It does, in Claude Code's CLAUDE.md, the markdown instruction file Claude reads at the start of every session. CLAUDE.md is the place for whatever she would otherwise re-explain. Four signals show that it is time to add an entry:

* Claude makes the same mistake a second time.
* A code review catches something Claude should have known about the codebase.
* She types the same correction or clarification that she typed last session.
* A new teammate would need the same context to be productive.

Mei's case matches the third signal, so she adds one line about the date helper to CLAUDE.md.